Callback semantics in the Model Context Protocol (MCP) have to stay coherent over stdio, Streamable HTTP and any future transport, and guarantees about delivery and ordering rest on transport capabilities. For that reason two Working Groups coordinate on how delivery behaves per transport. A change to the wire format or the session model belongs to the Transports WG, and it is out of scope for its partner, the MCP Tasks and Events Working Group.